One request builder serves two models at a train-trip planner. With `claude-opus-5-6`, responses to hard connection puzzles include a `thinking` block. With the second model, a Claude 4.6 or later one, they never do, although the payloads match.

The difference lies in the defaults. In the Claude Messages API, `claude-opus-5-6` has thinking on by default, so it needs no extra setting. A Claude 4.6 or later model that has thinking off by default uses it when the request includes this field:

```json
"thinking": {"type": "adaptive"}
```

The planner's builder should add the field for the second model. Two consequences come with it. Thinking tokens count toward `max_tokens`, so the limit needs room for the reasoning as well as the itinerary. Thinking is also billed as output, even when the block's `thinking` field is empty because the request didn't ask for a summary.